**Q: We deny the `ExitWorktree` tool so that Claude Code stays inside `.claude/worktrees/`. A teammate says that one rule isn't enough anymore. Who's right?**

Your teammate, unless you're working in Claude Desktop. Claude Code 2.1.361 (January 6, 2027) changed this so that a deny rule on `ExitWorktree` alone no longer keeps Claude within `.claude/worktrees/`. Claude Desktop was the stated exception to the change.

To keep Claude confined to that folder elsewhere, deny `EnterWorktree` too, so that your deny rules cover both tools:

- `ExitWorktree`
- `EnterWorktree`

If your configuration was written before 2.1.361 and lists only `ExitWorktree`, add the second rule.